One to two months was how long a corporate marketing team could need to move a single executive thought leadership piece through interview scheduling, input collection, drafting, revisions and approvals. Anthropic's case study reports that timeline falling to the same day, quick enough to answer policy changes, market shifts and industry developments. Teams got there by interviewing leadership, generating a first draft and sending it for approval in one motion with Pressmaster, a platform built on Claude.